Anthropic's review team might continue to review a workspace's data for a while after you switch that workspace to your own Amazon S3 bucket. This is expected behavior under Enterprise Frontier Safeguards, a beta feature, and it can occur even when setup succeeded. It applies when the storage change also ends Anthropic's review, a step that can need as much as 2 hours. The setting being switched off is Anthropic Human Review.